Suppose a team has a large set of questions that need current web information and wants to submit them to Claude as a batch. It can do so by including the web search tool in its Message Batches API requests. Batching doesn't change the price of the search calls: each one costs what it would in an ordinary Messages API request.